**`server_retry`: my bug or Anthropic's side?**

*I saw this once in my Claude Code spawn hook's log and started auditing the script.*

You can stop the audit, because your hook didn't fail. In a Claude Code self-hosted environment (public beta on Team and Enterprise plans), the `spawn-runner` hook gets the cause of each request in `CLAUDE_RUNNER_SPAWN_REASON`. The value `server_retry` means Anthropic gave up on the previous spawn request, or on starting the session on its runner, and is retrying.

A single request with this value needs no action beyond starting the runner as usual. If the value keeps appearing, whether on one session or across many, report it to your Anthropic account team. The variable requires Claude Code v2.1.318 or later on the orchestrator.